Referring to KMS keys by alias won't work in one place during an Enterprise Frontier Safeguards (beta) customer-owned storage setup: the default encryption of the Amazon S3 bucket. **Test setup** in the Claude Console's **Connect storage** dialog fails when that setting holds an alias name or an alias ARN. Switching to the bare key ID doesn't help, because the test fails on that form too. Set the bucket's default encryption to the key ARN of the KMS key that you created for the bucket.